**Logging estimated cost as results arrive in the TypeScript Agent SDK**

To log the cost estimate each time a result arrives in single message input mode, a TypeScript program loops over the message stream, filters on `message.type === "result"`, and catches errors around the whole loop. The stream comes from the Claude Agent SDK's `query` function in the `@anthropic-ai/claude-agent-sdk` package, and the amount, which only approximates the bill, is `message.total_cost_usd`.

```typescript
import { query } from "@anthropic-ai/claude-agent-sdk";

try {
  for await (const message of query({ prompt: "Summarize this project" })) {
    if (message.type === "result") {
      console.log(`Running total: $${message.total_cost_usd}`);
    }
  }
} catch (error) {
  console.error(`Session ended with an error: ${error}`);
}
```